Sign-in troubleshooting entries are the part of the Claude Enterprise MCP tunnels documentation that covers failed OAuth sign-ins to tunneled MCP servers. You search them by symptom. Their place in the workflow is the verification step: you connect the server's connector from your own connector settings in claude.ai, sign in, and approve access. When the connector still fails to show as connected, note what you observed and find it among these entries.